**One baseline for how Claude Code asks for approval**

Priya maintains a payments library and has been typing "check with me before you do anything" at the start of every Claude Code conversation. Claude Code has a setting for this: the permission mode, which is the baseline approval behavior for a session.

Six modes are available:

- `default`
- `acceptEdits`
- `plan`
- `auto`
- `dontAsk`
- `bypassPermissions`

Because the mode is the baseline for the session, Priya can pick the one she wants and stop restating her preference in prose. She could choose `plan`, for example, in which Claude researches and presents a plan for approval before it starts the work. If she later needs finer control over particular tool calls, permission rules sit on top of whichever mode she has selected.